# Troubleshooting: a Bash status line cache in Claude Code misbehaves

A Claude Code status line script receives session JSON on stdin and prints the text of the bar at the bottom of the interface. These two faults appear in Bash scripts that cache git results in a temp file.

## Symptom: git runs on every invocation even though a cache exists

**Cause.** The cache filename contains a process-based identifier. In Bash this is `$$`; the equivalents are `os.getpid()` in Python and `process.pid` in Node.js. Each of them has a new value every time the status line script is invoked, so the script looks for a file that no earlier run wrote, and the cache is defeated.

**Fix.** Name the file with `session_id` from the JSON input. That value holds steady for the whole life of a session, and each session has its own:

```bash
input=$(cat)
SESSION_ID=$(echo "$input" | jq -r '.session_id')
CACHE_FILE="/tmp/statusline-git-cache-$SESSION_ID"
```

## Symptom: the age calculation works on macOS but breaks on Linux

**Cause.** The two forms of `stat` are in the wrong order. Linux prints a file's last-modified time with `stat -c %Y`, and macOS does it with `stat -f %m`. When the macOS form runs on Linux, it writes a filesystem report to stdout and only then fails. The command substitution captures that report, and the arithmetic that subtracts the timestamp from the current time breaks.

**Fix.** Try the Linux form first, fall back to the macOS form, and end with `0`:

```bash
stat -c %Y "$CACHE_FILE" 2>/dev/null || stat -f %m "$CACHE_FILE" 2>/dev/null || echo 0
```